A recorded trace starting at a named entry point is what lets a code path count in the inventory; items lacking that proof stay out of every count and appear in a separate list. The requirement holds even though the comparison is exhaustive, setting each message type against each state under each configuration. Claude receives both instructions from stage 2 of the Claude Security plugin's attack-surface-analysis pipeline, the Early Reachability Audit.